An IT lead at a logistics firm runs Claude's desktop app for the dispatch and planning staff, with every request routed through a model provider that the firm set up itself. She wants to know whether she can stop Claude from using its memory for those employees.

Since Dec 10, 2026, she can, with one boundary. On that date Anthropic announced memory controls for Claude Desktop on third-party (3P). The announcement applies to organizations that send Claude Desktop's inference through a provider they configure, which matches her setup. Admins in such organizations gained the ability to turn off Claude's memory outside Code, so the control does not extend to Code.

She makes the change by adding `mcp__memory` to `disabledBuiltinTools`. The entry works in version 19.9903.0 and later of Claude Desktop on third-party (3P).